**Wait tool availability after mid-conversation tool changes**

The wait tool for async tools has an availability requirement on the Claude Messages API that matters when you use mid-conversation tool changes, a beta feature that adds and withdraws tools with `tool_addition` and `tool_removal` blocks. If a request includes a running result or a late result of an async tool call, the wait tool must be available after the request's last message. A request that doesn't meet this condition returns a 400 error.